**What work does automated debugging with Claude actually take off my plate?**

It replaces the manual routine for a production failure on AWS. Done by hand, that routine means hunting through CloudWatch logs to find error messages, parsing complex error details and stack traces, working out why the code behaves differently in production, and then fixing the issue and redeploying. Those steps can eat a lot of time, particularly when a cryptic message such as "The provided model identifier is invalid" is buried in extensive log output. In an automated debugging workflow, Claude analyzes the logs and attempts the code fix, and the result reaches you as a pull request to review.